**General Legal connector for Claude: questions and answers**

*I saw "General Legal" in the Claude marketplace. Is that a software company or an actual law firm?*

General Legal is a law firm. Its listing in the Claude marketplace describes the firm as one that "combines world-class attorneys with AI-native execution," which is the firm's own characterization of itself. What appears in the marketplace is its connector, an integration that links Claude to the firm's service. The review work is done by General Legal's attorneys: you send a contract through Claude, an attorney at the firm reviews it, and the result comes back to you through Claude.

*What does the General Legal connector do, in short?*

It handles a contract review exchange with General Legal's attorneys from inside Claude. The marketplace listing names three steps. You submit a contract for attorney review, you answer whatever questions the attorneys raise, and you get a redlined document back, meaning a version with the proposed edits marked. All three steps happen without leaving Claude, so you can send the contract, reply to the attorneys and collect their markup in one place.

*I assume going through Claude means I get some lighter, automated tier of General Legal instead of their real lawyers. Is that how it works?*

According to General Legal, no. The firm says its connector uses "the same elite counsel in a new, seamless package," so what changes is how you reach the firm. Its pitch is that you can kick off new legal projects from the Claude conversations and workflows you are already in. From there, the firm says, you can open matters (a matter being an individual legal project with the firm), ask questions, respond to your attorney's comments, and download the redlined document, all through Claude.

*We don't always have a draft ready. Sometimes I just have a legal question. Can I still open something with General Legal through Claude, and what else can I do once it's open?*

Yes. The General Legal connector lets you start a matter from either a question or a document, so a finished draft is not required. The listing names five capabilities in total:

- Starting a matter from a question or a document
- Securely uploading contracts and documents
- Tracking review status across your matters
- Messaging your attorney in the matter thread
- Downloading reviewed, released versions

The matter thread is where you exchange messages with your attorney about that matter. Note that the download capability is described as covering versions that have been reviewed and released.

*Do I need a General Legal account before I connect it to Claude? And my understanding is that only my own company can see what I upload. Correct?*

An existing account is not required. You sign in with a General Legal account if you have one, and if you don't, you can create one while connecting. On visibility, your understanding matches what the firm states. General Legal's marketplace listing says: "Your documents are only visible to your own organization." That statement is General Legal's own claim about its service, and it sets the boundary at the organization, not at the individual user.

*Tool list for the General Legal connector?*

The General Legal connector for Claude provides eight tools, which are the named operations the connector makes available in Claude:

```
confirm_upload
download_contract
list_contracts
list_deals
list_thread_messages
reply_to_thread
start_deal
upload_document
```

Two of the names refer to uploads (`upload_document` and `confirm_upload`), two to contracts (`list_contracts` and `download_contract`), two to threads (`list_thread_messages` and `reply_to_thread`), and two to deals (`start_deal` and `list_deals`). The tool names use the word "deal," while General Legal's description of the connector speaks of "matters," so no tool has "matter" in its name.